# Code Review: A Bash Script That Revokes a Claude API Key

The script under review calls the Claude API's Revoke API Key endpoint, which turns a key off permanently and irreversibly.

```bash
curl -s -o /dev/null \
    https://api.anthropic.com/v1/organizations/api_keys/$API_KEY_ID/revoke \
    -X POST \
    -H 'Content-Length: 0' \
    -H "Authorization: Bearer $ANTHROPIC_API_KEY"
echo "revoked"
```

**What is correct.** The URL, the empty-body POST and the bearer header all match Anthropic's example request. Leaving out `anthropic-version` is allowed, because that header is an optional string here, although the example request sends `anthropic-version: 2026-10-21`.

**Problem 1: success is assumed.** The script prints "revoked" whatever the status. After a 5xx error the key might still work, and the request has to be sent again.

**Problem 2: the body is thrown away.** This endpoint's own error codes, `api_key_requester_unconfirmed` and `sandbox_egress_restricted`, both use HTTP 403. They are distinguished only by the value of `error.details.error_code` in the response body, which `-o /dev/null` discards.

**Suggested revision:**

```bash
code=$(curl -s -o response.json -w '%{http_code}' \
    https://api.anthropic.com/v1/organizations/api_keys/$API_KEY_ID/revoke \
    -X POST \
    -H 'Content-Length: 0' \
    -H 'anthropic-version: 2026-10-21' \
    -H "Authorization: Bearer $ANTHROPIC_API_KEY")

case $code in
  200) echo "revoked" ;;
  403) jq -r '.error.details.error_code' response.json ;;
  5??) echo "key might still work: send the request again" ;;
  *)   echo "HTTP $code"; cat response.json ;;
esac
```

The final branch is needed because the general HTTP errors of the Claude API can also come back from this endpoint.